**Q: How does the Claude Tag API decide that a domain on a Bundle is a duplicate, and can I find out which one I collided with?**

In the beta Claude Tag API, a Bundle holds Bundle Domains, and the duplicate check looks at two fields, `match` and `action`. When another Bundle Domain of the same Bundle has the same `match` and `action`, the API returns HTTP 409 with the error code `domain_already_exists`.

The response identifies the existing entry for you. The error's details, of type `BetaDomainAlreadyExistsErrorDetails`, include `domain_id`, which is the identifier of the Bundle Domain that already has those values. Bundle Domain identifiers given there start with `apr_`.